**Reading the result of a Compose backup check**

*What does success look like when I load a self-hosted Claude Managed Agents backup into the `_restored` test database on Docker Compose? If it fails, must I drop anything by hand before retrying?*

Success is two lines, `DROP DATABASE` and `CREATE DATABASE`, with no error following them. If an error does appear, fix its cause and run the same load command again. No manual drop is needed, because that command begins with `DROP DATABASE IF EXISTS` on the test database and then creates it.

Once you're finished, remove the test database from the stack's Compose directory:

```bash
docker compose exec -T postgres sh -c 'psql -U "$POSTGRES_USER" -d postgres -c "DROP DATABASE ${POSTGRES_DB}_restored"'
```